Years ago a ride-hailing company added a step that romanizes driver feedback, so Bengali comments land in the database spelled out in Latin letters. Now a developer is wiring that feedback into Claude Sonnet 5.6 to sort complaints, and the romanized column is the easiest one to read from.

That column is the wrong input. Transliteration, meaning the rewriting of a language in another alphabet, is a pitfall in multilingual work with Claude. For optimal results, text should be submitted in its native script.

Claude processes input in most world languages that use standard Unicode characters, so Bengali script can go straight into the message content. The developer moves the Claude call ahead of the romanizing step, sends each comment as the driver typed it, and states in the system prompt that the input is Bengali.